`client.organization().federation()` begins the method chain that Anthropic's Java and Rust SDKs both use for Workload Identity Federation issuers and rules in the Admin API. Calling `.issuers()` next gives the registered OIDC identity providers, and `.rules()` gives the rules that bind an issuer to a service account. The service-account method hangs off `client.organization()` and is named differently in each SDK.

```
Java, Rust:  client.organization().federation().issuers()
Java, Rust:  client.organization().federation().rules()
Java:        client.organization().serviceAccounts()
Rust:        client.organization().service_accounts()
```